**Q: What does `enable_byop` do in a Zoom Cobrowse token, and what happens if I leave it out?**

BYOP stands for Bring Your Own PIN, and `enable_byop` is the field in a Zoom Cobrowse SDK JSON Web Token (JWT) payload that enables it. A value of `1` turns Bring Your Own PIN on. A value of `0` leaves it off, and so does omitting the field.

The get-started guide in the Zoom plugin for Claude, found in Anthropic's knowledge-work-plugins repository, lists `enable_byop` as the one optional entry in its payload table. The other six fields are required: `app_key`, `role_type`, `iat`, `exp`, `user_id` and `user_name`. The guide's sample customer and agent payloads both omit `enable_byop`, which means Bring Your Own PIN is off for them.